**Feeding plugin check results into a dashboard**

Omar scrapes terminal text with regular expressions to chart problems in his team's Claude Code plugins. He wants structured data.

Adding `--json` to `claude plugin validate` (Claude Code v2.1.259 or later) writes the report to stdout as one JSON object:

```bash
claude plugin validate ./my-plugin --json
```

Its top-level fields include:

* `success`: the verdict that the exit code also gives
* `strict`: whether warnings counted as errors
* `target`: the resolved path that was validated
* `manifest`: the manifest's own result, or `null` when the run had no manifest
* `contents`: results for files with an error, warning, or note, each with its `file` and with `errors`, `warnings`, and `notes` arrays

One layout needs care. For a directory holding both a marketplace file and a plugin manifest (both are validated from v2.1.289), `manifest` carries the marketplace result and the plugin's results appear in `contents`.